**I know the data controls API needs ownership proof, approval and an opt-in, but I can't find how to do any of them. Where are the steps?**

They are in the setup guide, which you get from your Anthropic account team along with access to Enterprise Frontier Safeguards (EFS), in beta on Google Cloud's Agent Platform. The guide has the full procedure for setting a project's Cloud Storage buckets and optional Cloud KMS keys, including how to meet the beta API's requirements and how to opt the project in so that EFS uses the bucket. For supported models and enrollment steps, see Google's EFS documentation at https://docs.cloud.google.com/gemini-enterprise-agent-platform/models/partner-models/claude/enterprise-frontier-safeguards. Without an account team, contact Anthropic's sales team.